After a merger, a ticketing company for concert venues has one team on AWS and another on Google Cloud. The developer of its fan-support bot wants to know whether prompts are kept under different rules in each place.

Two options keep the rules aligned. Claude Platform on AWS and Claude Models on Google Cloud (Anthropic managed) both follow the same data retention policy as the first-party Claude API, with Anthropic as the data processor. Zero data retention (ZDR), under which Anthropic does not store prompts or responses at rest after responding except to comply with law or combat misuse, is available on both on request through the Anthropic account representative. It is enabled per organization and does not extend automatically to other organizations under the same account. Amazon Bedrock and Claude Models on Google Cloud (Google managed) differ, since the cloud provider is the data processor there.